**Questions Sales Leaders Ask About Salesforce in Claude**

*Who was using the plugin when it was announced?*
Anthropic's announcement of Salesforce in Claude, its beta plugin built with Salesforce, named GitLab, Siemens, and Legora as Anthropic customers that had deployed it to their organizations. It put the number of Salesforce sellers using it in their work at 14,000.

*What has Salesforce's leadership said about it?*
Alexa Vignone, Salesforce's President and Chief Revenue Officer, said sellers can begin the day with their pipeline review finished and the account history already in place. In her words, "That time goes straight back into customer conversations."

*Does it offer anything to a manager, or only to individual sellers?*
Sales leaders can run the same pipeline views across the team. These views are interactive dashboards that show coverage by stage, identify the deals most likely to slip along with why, and drill down by account. Sellers can share their dashboards with leadership or the team, and Claude can draft the forecast narrative in the format leadership expects. Anthropic also offers sales leaders a guide on running an effective sales organization with Claude.

*Does the plugin replace Salesforce or widen what a seller can see?*
Salesforce remains the system of record. Each seller signs in with Salesforce credentials, and Claude's reading is confined to what that seller's permissions allow.

*Can Claude change records without asking?*
By default, Claude asks the seller to approve every proposed change before writing it.

*Is the data used for training?*
Anthropic says that on Team and Enterprise plans it does not train its models on customer data by default.